**Q: I figured citations for search results would be a request-wide switch, so I've been hunting for it next to `Model` and `MaxTokens` in `MessageNewParams`. Where does it go in the Go SDK?**

It goes on the search result block itself. In the Anthropic Go SDK, `anthropic.SearchResultBlockParam` (the struct for a Claude API `search_result` block, which carries text you retrieved) has a `Citations` field of type `anthropic.CitationsConfigParam`. Set its `Enabled` value with the `anthropic.Bool` helper:

```go
anthropic.ContentBlockParamUnion{OfSearchResult: &anthropic.SearchResultBlockParam{
    Source:    "https://docs.example.com/returns",
    Title:     "Return window",
    Content:   []anthropic.TextBlockParam{{Text: "Items can be returned within 30 days."}},
    Citations: anthropic.CitationsConfigParam{Enabled: anthropic.Bool(true)},
}}
```

The response uses the same field name for a different job: `Citations` on each returned `TextBlock` is where the cited text comes back.